**Limiting which MCP servers employees connect**

An organization that wants a say in which MCP servers its developers use has to configure that control, because nothing limits the choice until an administrator acts. With managed MCP configuration in Claude Code, the administrator can hand out servers to all users, hold everyone to an approved fixed set, or turn MCP off altogether. The reach of these controls is whatever Claude Code loads on its own, and the claude.ai connectors that Claude Code fetches fall within it.